**Our laptops still have `managed-settings.json`, and Code sessions in Claude Desktop seem to skip most of the JSON that I saved on the Enterprise Admin Console's Claude Code page. How do I fix it?**

Add this to the computer's Claude Code managed settings (the file, a macOS MDM profile, or a Windows registry policy):

```json
{
  "parentSettingsBehavior": "merge"
}
```

Without it, Claude Code ignores most of the console's JSON in Code sessions on that computer. The JSON reaches Code sessions in Claude Desktop 19.56994.0 or later. Hooks have an exception: if the managed settings also set `allowManagedHooksOnly` to `true`, the JSON's hooks don't run in Code sessions there, so add your hooks to the managed settings too.